Having Claude find verification codes is on by default on Team plans, according to Anthropic's Claude changelog entry of December 18, 2026. The feature lets Claude locate a two-step verification code in a connected app during a browser task and fill it in with the user's OK. Admins who don't want it active can turn it off in Organization settings.